The `server-side-fallback-2026-07-01` beta of the Claude API defines how four settings resolve for each attempt on a fallback model: `output_config.effort`, `output_config.task_budget`, `thinking` and `speed`. The order is:

1. The value on the model's own `fallbacks` entry.
2. The request's value, if the fallback model supports it.
3. The fallback model's default, with no error.

The response doesn't report what an attempt resolved to. The one exception is speed, which appears in `usage.speed`.